The internal help contact for a Claude Team or Enterprise organization is saved without any confirmation email being sent. A Primary Owner or Owner who sets it should therefore check the address in the Email field before clicking "Save changes." Members will rely on that address, shown in Settings > Account, when they have questions about access, seats, or features the organization manages.